**Q: We did a big cleanup last week and archived a lot of old things. Now one of our scheduled Claude Managed Agents deployments has paused itself. How do I tell which archived item caused it?**

Read `paused_reason` on the deployment object. In the Claude Managed Agents beta, when a scheduled fire records a failed run whose error auto-pauses the deployment, `paused_reason.type` is `"error"` and `paused_reason.error.type` names the cause. Five values point to archived dependencies:

- `agent_archived_error`: the deployment's agent
- `environment_archived_error`: the deployment's environment
- `workspace_archived_error`: the deployment's workspace
- `memory_store_archived_error`: a memory store that the deployment references
- `vault_archived_error`: a vault that the deployment references

An archived vault, for example, looks like this:

```json
"paused_reason": {
  "type": "error",
  "error": { "type": "vault_archived_error" }
}
```